A status of **Not approved** leaves two actions open to a developer working on sign-up from your connector, the Signing in with Claude beta feature that offers **Continue with Claude** to people who add a connector. You can contact Anthropic support to find out why the connector wasn't approved, and you can request the review again. The status appears in the **Sign-up with Claude** column of the connector's row in the Claude Console, which is the place to look because Anthropic doesn't email review results.